A teaching assistant is building an agent that only runs small calculations in a shell. It never has to reach a website, and he wants to know where its commands will run and how to set that place up.

Claude Managed Agents calls that place an environment: the container where the agent's tools execute while the session's agent loop runs on Anthropic's infrastructure. For an agent that needs no outbound network, he creates one with the Python SDK like this:

```python
environment = client.beta.environments.create(
    name="otel-cookbook",
    config={
        "type": "anthropic_cloud",
        "networking": {"type": "limited"},
    },
    betas=BETAS,
)
```

`client` is his Anthropic client and `BETAS` is the list of beta names for the call. The config sets the type to `anthropic_cloud` and networking to `limited`. He then passes `environment.id` as `environment_id` to `client.beta.sessions.create`.